**Q: I'm reading through the Claude for Manufacturing plugin and found a file called `shared/artifact-style.md`. What is it for?**

That file defines the "house look" of the plugin, which lives in Anthropic's GitHub repository anthropics/claude-plugins-official under `plugins/claude-for-manufacturing/`. It sets out a single visual system shared by all of the plugin's skills, so that any page one skill produces reads as the same product as a page from another skill. The file gives the skills two instructions up front. They are to read it before building any HTML artifact, meaning a page the user opens, reads, and saves or forwards. They are also told not to invent a new palette per skill.